Sketching a crossword-building tool, a developer draws three separate client classes: one for what the puzzle editor types, one for her yes-or-no decisions, and one for returning dictionary lookups to the agent.

A single helper covers all three. A Claude Managed Agents (beta) session accepts user messages, tool confirmations and custom tool results through one C# SDK call, `events.Send(session.ID, new() { Events = [e] })`. It takes `BetaManagedAgentsEventParams` values from the `Anthropic.Models.Beta.Sessions.Events` namespace.

```csharp
using Anthropic.Models.Beta.Sessions.Events;

var events = client.Beta.Sessions.Events;
Task Send(BetaManagedAgentsEventParams e) => events.Send(session.ID, new() { Events = [e] });

await Send(new BetaManagedAgentsUserMessageEventParams
{
    Content = [new BetaManagedAgentsTextBlock { Text = "Build a grid themed on rivers" }],
});
```

The editor's decisions go out as `BetaManagedAgentsUserToolConfirmationEventParams`, and lookups as `BetaManagedAgentsUserCustomToolResultEventParams`. Open the event stream before sending a message, because it delivers only later events.